**Is a custom tool call always streamed before its result in Claude Managed Agents?**

*I built my Rust loop assuming call first, result second. Safe?*

No. In Managed Agents (beta), the server's `UserCustomToolResult` event can show up ahead of the `AgentCustomToolUse` event it belongs to. Track which calls have results so that you never execute one of them: add each `custom_tool_use_id` to a closed set, remove it from your map of approved calls waiting to run, and ignore any call whose ID is in the set.

```rust
use anthropic::types::beta::sessions::events::BetaManagedAgentsStreamSessionEvents as Event;

let mut approved = std::collections::HashMap::new();
let mut closed = std::collections::HashSet::new();
while let Some(event) = stream.try_next().await? {
    match event {
        Event::AgentCustomToolUse(call) if closed.contains(&call.id) => {}
        // Further arms check the permission and call approved.insert(call.id.clone(), call).
        Event::UserCustomToolResult(result) => {
            approved.remove(&result.custom_tool_use_id);
            closed.insert(result.custom_tool_use_id);
        }
        _ => {}
    }
}
```

Place the guarded arm above your other `AgentCustomToolUse` arms so that it matches first.